**Naming who approves particular paths**

When certain files in a GitHub repository need approval from specific owners, two mechanisms are available. On the GitHub side, a branch rule can demand a review from a Code Owner, drawn from CODEOWNERS. Inside a Claude Approvals policy, the owners are named by writing a rule whose `paths` match their files and whose `seats` use a people list.